**Q: New to Claude Code here. I cloned a repo whose `.claude/settings.json` enables a plugin hosted on GitHub. Shouldn't it download automatically when I open the project?**

No, because enabling and installing are separate steps. A repository's `.claude/settings.json` can switch a plugin on for everyone who opens that repository, but those settings don't install anything. When the plugin comes from an external source, such as a GitHub repository or an npm package, Claude Code leaves it undownloaded until you install it yourself.

To install it for the project, run this in your shell, filling in the plugin's name and its marketplace (the catalog that Claude Code installs it from):

```shell
claude plugin install <name>@<marketplace> --scope project
```

Afterward, run `/reload-plugins` in your Claude Code session.